Developers who need to keep data in step between the copy of a Zoom App running in the main client and the copy running in a meeting can do so with `connect()` and `postMessage()` from the Zoom Apps SDK. A worked treatment, covering basic setup, a pre-meeting settings pattern and a message protocol, comes with the Zoom plugin for Claude in the partner-built folder of the anthropics/knowledge-work-plugins repository. That example belongs to the plugin's zoom-apps-sdk skill and is titled "App Instance Communication".